**How to run a first browser task from the Claude Code CLI**

These steps assume a Chromium-based browser with the Claude in Chrome extension (version 1.0.36 or later), a Pro, Max, Ultra, Team, or Enterprise plan directly from Anthropic, and a Claude Code sign-in through `/login`.

1. Start a session with Chrome connected by passing the `--chrome` flag in your shell:

   ```bash
   claude --chrome
   ```

2. On the first launch with Chrome, read the dialog that introduces the integration and explains how site permissions work, then press Enter. This dialog appears only once.

3. Describe the browser task in ordinary words at the Claude Code prompt:

   ```text
   Go to code.claude.com/docs, click on the search box,
   type "hooks", and tell me what results appear
   ```

4. Approve the permission request if one appears. You can recognize it by its opening words, `Claude in Chrome wants to`. One of its options allows all actions on that site for the session.

5. Pick a browser if Claude asks. That question comes up when a browser action starts while several browsers are connected and you haven't chosen one.

Claude then opens a new tab and begins the task.

For anything related to the connection, run this command inside Claude Code at any time:

```text
/chrome
```

It lets you check the connection status, manage permissions, reconnect the extension, or choose which connected browser to use.